An engineering manager named Tomás has a mixed list for Monday: find an internal document, file two tickets, look after the current sprint and produce a summary for his director. He would like to ask for each of these in ordinary sentences.

The Atlassian MCP plugin, which connects Claude Code to Atlassian Cloud products such as Jira, Confluence and Compass, covers that list. According to its Claude marketplace listing, users can search their organization's knowledge base, create and manage issues, manage sprints, access documentation, generate status reports and automate common workflows. All of this is done through natural language commands. With his Atlassian Cloud account connected, Tomás can type a request such as "Generate a weekly status report for the Engineering project and publish to Confluence" to handle the director's summary.